# Troubleshooting: Claude Code can't confirm that Remote Control is allowed

Remote Control is the Claude Code feature that lets you continue a session running on your own machine from claude.ai/code or the Claude mobile app. Some of its errors mean that a check could not be completed, which is different from being refused. Three messages begin with "Couldn't verify".

**"Couldn't verify Remote Control eligibility"**

*Cause:* Claude Code tried to ask the feature-flag service whether your account has Remote Control enabled and could not reach it. Usually the machine is offline, or a proxy is blocking the request.

*Fix:* try again when the machine has network access. For more detail, run:

```bash
claude doctor
```

**"Couldn't verify your organization's Remote Control policy"**

*Cause:* Claude Code ran into an error while reading that policy.

*Fix:* the same as for the eligibility message. Retry with a working network, or use `claude doctor` for details.

**"Couldn't verify your organization's policy for remote control"**

*Cause:* the organization's policy hasn't been loaded on this machine, for example because Claude Code was started offline. This wording belongs to v2.1.281 and later. Before v2.1.281, Claude Code reported the same state as "Remote Control is disabled by your organization's policy", so on an older version that message doesn't always mean a policy is really blocking you.

**When it is a real refusal**

On Team and Enterprise plans, Remote Control is off by default. Until an Owner turns on the **Remote Control** toggle at claude.ai/admin-settings/claude-code, members see "Remote Control is disabled by your organization's policy". The toggle is a server-side organization setting, so restoring your own network connection does not change it.